**Referencing a photo by its file ID**

*Chatty context: our Rust app lets people send in pictures of their plants, and we upload them with the Claude Files API. I figured anything uploaded counts as a "document" when I mention it in a message. Is that right?*

Not for pictures. The Anthropic Rust SDK has a separate constructor for images: `ImageBlockParam::from_file_id`, which takes the ID of the uploaded file. Use it whenever the message should show Claude an image that you uploaded through the Files API.

`DocumentBlockParam::from_file_id` is the counterpart for documents such as PDFs. Both constructors are named `from_file_id` and both work from the `id` that `client.files().upload(upload).await?` returns, so the choice comes down to the block type. Your plant photos go through `ImageBlockParam`, and a PDF care guide would go through `DocumentBlockParam`.